**Q: Once a customer links their Claude Console org through linked billing, all their Claude usage in my app goes on their bill, right? I was about to put that in our onboarding copy.**

Hold that copy unless it's true for your app. Linked billing, a beta feature in which Anthropic bills your customer's linked organization directly, covers two endpoints: `/v1/messages` and `/v1/chat/completions`. The Message Batches API and Claude Managed Agents aren't covered yet.

Even on the covered endpoints, who pays is a choice that you make on each request: the customer or your platform. If only some of your features bill the customer, tell customers which ones. Don't state that all Claude usage is billed to their organization unless it is.